**Review: a welcome note for new Claude Code users**

An administrator on Claude for Enterprise drafted this note and asked a colleague to review it:

> Claude Code is ready for you. Install it and sign in with your work account. Message me if login fails.

**Comment 1: give the login fixes up front.** The most common ones are short enough to include. Someone signed in to a different account runs `/logout` and then `/login`. If the enterprise auth option is missing, `claude update` is the fix. After any update, the terminal should be restarted.

**Comment 2: add something to learn from.** Claude Academy (academy.claude.com) has two free courses that people take at their own pace, Claude Code 101 and Claude Code in Action.

**Comment 3, for you rather than the note: decide how you'll follow adoption.** On Teams and Enterprise, the analytics dashboard at claude.ai/analytics shows adoption and contribution metrics with a leaderboard. The dashboard at platform.claude.com/claude-code belongs to Claude Console and shows per-user usage and spend metrics, so use the first address for our plan.

Revised note:

> Claude Code is ready for you. Install it and sign in with your work account. Wrong account? Run `/logout`, then `/login`. No enterprise auth option? Run `claude update` and restart your terminal. To get started, take Claude Code 101 or Claude Code in Action, both free at academy.claude.com.